Net-new lists, territory planning and top-of-funnel expansion all deal with companies that a Common Room workspace doesn't hold yet. For such companies, signals, scores and activity are unavailable, so filtering rests on industry, size, geography, funding, revenue and tech stack, which are firmographic and technographic attributes. The object type that the Common Room plugin's prospect skill has Claude query for this work is `ProspectorCompany`.